**Zoom data that GraphQL can read but not change**

An integration that wants to modify chat channels, groups, reports, dashboards or cloud recordings will find no mutation for any of them in Zoom's beta GraphQL offering. Reading is possible, though not evenly: queries are partial for Chat Channels, Groups and Reports and complete for Cloud Recordings and Dashboards. These limits apply to the Zoom GraphQL API as the partner-built Zoom plugin, published in Anthropic's knowledge-work-plugins repository, records them in its rest-api skill.